**My filter over Claude models in Python is just `m.capabilities.thinking.types.adaptive.supported and m.max_input_tokens >= 200_000`. How do I make it sturdier?**

Add two guards, one for missing capability data and one for an empty context-window value:

```python
matches = [
    m for m in client.models.list()
    if m.capabilities
    and m.capabilities.thinking.types.adaptive.supported
    and (m.max_input_tokens or 0) >= 200_000
]
```

`m.capabilities and` comes first because the Models API's `capabilities` object can be `None` in the Python SDK; such models are skipped before the deeper path is read. `or 0` substitutes zero when `max_input_tokens`, the context window, is empty, so the comparison with `200_000` doesn't fail and that model is simply left out. The result holds models with adaptive thinking and a context window of at least 200,000 tokens.